Claude 3.5 Sonnet and the Artifacts feature both became available on June 20, 2024. The shared date is recorded in the evaluation output of the Claude Cookbook's "Retrieval augmented generation" guide (July 2, 2024), where a generated answer and its reference answer each gave that day for the model and for the feature.